`web_fetch` and `web_search` are the two web tools in the Claude Managed Agents toolset `agent_toolset_20260401`. Their `enabled` flag should be true only when the job as described needs the web. An agent built for general-purpose or open-ended work keeps both off, and whoever builds it tells the user how to switch them on. These Python entries form the toolset's `configs` list:

```python
configs = [
    {"name": "web_fetch", "enabled": False},
    {"name": "web_search", "enabled": False},
]
```